**The citation-enabled document block for plain text**

A `document` content block is how plain text is made citable in the Claude API. Its `source` object has type `text`, media type `text/plain`, and the raw text in `data`. The block also carries a `title`, and citations are switched on for that block with `"citations": {"enabled": True}`. In Python, where `body` holds the text and `title` holds the document's name:

```python
{
    "type": "document",
    "source": {"type": "text", "media_type": "text/plain", "data": body},
    "title": title,
    "citations": {"enabled": True},
}
```